The Execution Role is one of two IAM roles created by the Claude Code Agent's AWS CDK stack in riv2025-long-horizon-coding-agent-demo, an archived Anthropic repository; the other is the Task Role. Its job is to pull images and write logs. The infrastructure README lists two items under it: the policy `AmazonECSTaskExecutionRolePolicy` and the permission `secretsmanager:GetSecretValue`. The repository's main README advises anyone adapting the code to review its IAM policies against their own threat model before deploying to an account with real workloads or data.